Anthropic's Claude Cowork deployment guide names four categories of good pilot use cases. High-volume, high-repetition work follows a knowable pattern, like meeting prep docs or data pulls. Information-dense synthesis is work where a human acts as the integration layer between systems, including pipeline reviews, regulatory monitoring and quarterly financial reports. Bottleneck-creating work is cross-functional, such as legal reviews of marketing blogs or creative briefs, and speeding it up unblocks everyone downstream. The fourth category is expertise-dependent but process-driven work.